**When an AI's political answer feels one-sided**

A reply about a political issue that seems to lean one way does not have to be accepted as it stands. The person asking can challenge it, request more nuance and balance, and state plainly that an honest discussion is what they want. These three moves are part of Anthropic's advice for talking about politics with an AI such as Claude.